**Q: Is a Claude Code session still capped at watching five artifacts? Also, how does a Markdown file look when published as one?**

The cap went up. Claude Code 2.1.271 (September 14, 2026) let a session watch up to 10 published artifacts at once, where the earlier limit was 5. Watching here means tracking an artifact for republishes made elsewhere, outside the session.

As for Markdown, the same release changed how such files appeared when published as artifacts. They rendered as styled document pages, with a title header, document typography and syntax-highlighted code. A Markdown report containing code blocks, for example, got highlighting on those blocks once published.